An accountant who automates spreadsheets on a Windows PC once set a system drive variable in his project's Claude Code settings. After updating, he finds the value no longer takes effect.

On Windows, Claude Code 2.1.285 narrowed what the `env` entry of project and local settings can set. That entry defines environment variables, and in those two kinds of settings it no longer sets:

- `ALLUSERSPROFILE`
- `SystemDrive`
- the `CommonProgramFiles` variables

These variables now have to be set in user settings or in managed settings instead. For the accountant, the fix is to take `SystemDrive` out of the project's `env` and put it in his user settings. Moving it from project settings to local settings would not help, because the restriction covers both.